**`BetaNavigationRefused` and `BetaDialogDismissed`**

`BetaNavigationRefused` and `BetaDialogDismissed` are entries that a driver puts in the `state_changes` of its state report in the beta browser toolset of Anthropic's SDKs. The first marks a navigation that the driver's request hook blocked. The second marks a native dialog that the driver dismissed, with its `kind` and `message`. The Python forms are:

```python
anthropic.tools.browser.BetaNavigationRefused()
anthropic.tools.browser.BetaDialogDismissed(kind=..., message=...)
```

TypeScript uses `{ type: "navigation_refused" }` and `{ type: "dialog_dismissed", kind, message }`.